**We're on Enterprise and the sharing switches under Policy are on, yet one of our analysts still can't share her plugin. She has a custom role. What did I miss?**

Check her role's capabilities. On Claude Enterprise plans, the **Policy** switches aren't enough for a member with custom roles. Go to **Organization settings > Roles**, open the role's **Capabilities** tab, and set what she needs:

* **To share with people**: **Share skills and plugins with org members**
* **To share with groups**: both **Share skills and plugins with org members** and **Share skills and plugins with groups**

The group capability alone doesn't allow group sharing. Keep the organization-level switches under **Policy** on too, because a role can't grant a capability that's off for the organization.